"Pricing Plans" is the first result that the tool returns, yet it is the second `search_result` block in the conversation when a pre-fetched "Product Overview" result already sits in the first user message. A `claude-opus-5-6` response from the Claude Messages API reflects that position in its citations, provided both blocks enable them. The overview, from `https://docs.company.com/overview`, is labelled 0, and the pricing page, from `https://docs.company.com/pricing`, is labelled 1. The field holding those numbers is `search_result_index`.